**Fixing a retry that missed its refund**

Rafael builds a sales email assistant. After a refusal, his code retried on a fallback model with the refund code attached. The answer came back, but the credit did not, and he started removing request fields by trial and error.

The beta Claude Messages API (POST `/v1/messages`) can name the fields for him. The code is the `fallback_credit_token`, which refunds the retry's cache-miss cost. When `usage.fallback_credit.status` has `type: "not_applied"` and `reason: "variant_fields_present"`, it also contains `remove_to_redeem`, a list of fields from his own request to remove so that a retry can redeem the token. The list is present exactly for that reason and is never null or empty.

The retry already served stays billed at normal price, since nothing redeems retroactively. A corrected re-send can still redeem if it falls inside the token's five-minute window, counted from the refusal.